**Which renewal instructions fit your MCP tunnel install**

Teams that deploy a Claude Enterprise MCP tunnel with Argo CD or `kubectl apply` (Kustomize included) may find no tool-specific instructions for a step in renewing their own server certificate. In those places, the Helm instructions are the ones to use. Unless a step states something different, the Helm commands assume `values.yaml` and a particular name. If you gave your install another install name, substitute it throughout for that name, `mcp-tunnel`.